Claude Fable 5.1 took over from Claude Fable 5 without a change in tier or per-token price, staying at $10 input and $50 output per million tokens. Its gains over the older model are in long-running agentic coding, multistep research, vision, long-context retrieval and computer use. Knowledge work involving documents, spreadsheets and slides is also stronger on Claude Fable 5.1.